The build turned red, yet the program runs fine. A mock-interview trainer in Python converts transcript lines into Claude messages with one helper that passes the speaker along as a variable, and since the move to Anthropic Python SDK v2 the type checker rejects its return statement.

`MessageParam` in v2 is a union with one type per role. A dict whose `role` is a variable able to hold more than one role fits none of those types. The effect is limited to type checking. Building the dict for a single role at a time clears it:

```python
# Before
def to_message(role: Literal["user", "assistant"], text: str) -> MessageParam:
    return {"role": role, "content": text}


# After
def to_message(role: Literal["user", "assistant"], text: str) -> MessageParam:
    if role == "user":
        return {"role": "user", "content": text}
    return {"role": "assistant", "content": text}
```